Where do a scheduled agent's opening instructions go when Claude Managed Agents resources are kept as files? A plain message is written as the Markdown body and is turned into a `user.message` kickoff. An Outcome kickoff is placed under `initial_events` in the frontmatter with the body left blank, and the two must not be combined. The frontmatter also carries `schedule`, `async_tools` and the remaining create-body fields. Paths identify the agent and environment, while an existing environment is referenced by `env_...` ID through `environment_id`. This file is `deployments/<name>.md`, the deployment (beta) definition for `ant apply`.